**No banner and no Beta token on our research preview MCP tunnel. Is the page broken?** *I'm an Owner in claude.ai dealing with a leak, and all I see is a field labeled Tunnel token.*

The page is working normally. A research preview tunnel shows a **Tunnel token** in place of a banner or **Beta token** when your organization doesn't have access to MCP tunnels. What you can do with that token decides your response. If you're able to show its value, use the steps for a tunnel marked "This is a beta tunnel," which archive the tunnel permanently. If rotating is the only option, use the steps for a **Beta token**.